A scheduling thread never leaves the owner's hands in Anthropic's Small Business plugin. For a meeting request, a calendar back-and-forth, or an agenda for a meeting already booked, Claude is instructed to write a draft reply, point out any calendar conflict, and report that the draft is waiting; booking, accepting and declining are all off limits. No handoff to another skill takes place. These instructions come from inbox-manager, which drafts the reply itself following `reply_drafting.md`.